The Super.com integration for Claude, which finds hotel deals on Super.com from inside Claude, provides four tools. Two of the tool names end in `_for_hotel` and two end in `_for_city`. The Claude marketplace listing gives them in this order:

- `get_rates_for_hotel`
- `get_lowest_price_for_hotel`
- `get_rates_for_city`
- `get_experiences_for_city`